**Q: New to Claude Code here. I tried messaging a cloud session from my terminal and got "Cloud sessions are disabled by your organization's policy. Contact your organization admin to enable them." What should I tell my admin?**

Tell them the `allow_remote_sessions` policy is off for your organization. That's what this error from `claude --cloud <session-id>` indicates, and naming the policy tells your admin which one to look at.

Read the exact wording before you escalate, though. If the message names a credential the session is using instead of the policy, it's a separate issue concerning your claude.ai login. Messages that begin `Couldn't verify your organization's policy` or `Cloud sessions aren't available:` are different too: they concern loading the policy.